**Will my older Cowork work disappear?**

An event planner built several things in Claude Cowork in July and still relies on them each week. Hearing that Cowork had changed the kind of output it makes, she worried that she would have to rebuild everything before her autumn bookings.

No rebuild is needed. What she made in July are live artifacts, the type Cowork produced before it switched to standard artifacts, meaning the same artifacts found elsewhere in Claude. Anthropic's claude.com changelog states: "Live artifacts made before August 19 stay in the Artifacts view and keep working." Her July work falls before that date, so it is covered. To find those items, she opens the Artifacts view, where they remain and continue to function.